After setting up a weekday reminder, a learner should verify that it exists. Claude Academy's AI Fluency for Scientists (beta) course says to do this by locating the first reminder. It can be looked for in the learner's own calendar, or in Claude, where the place to check is the sidebar entry named Scheduled.